The flashcards skill in Anthropic's law-student plugin sets four card-writing rules. First, one concept per card, so "Elements of negligence" becomes 4 cards, not 1. Second, the front is a question and not a topic: "Negligence duty" is its bad example and "What are the four elements of negligence?" its good one. Third, the back is a rule, not a paragraph, and an answer needing a paragraph gets split into multiple cards. Fourth, each card cites its source so it can be re-checked during drill.